**New registration** in the Microsoft Entra admin center creates the application that Claude Desktop uses for single sign-on to an LLM gateway. It is found under **Identity > Applications > App registrations**. Give the application a name such as `Claude Desktop gateway`, choose **Accounts in this organizational directory only**, and select **Register**. Then copy the **Application (client) ID** and **Directory (tenant) ID** from the overview page. The application needs neither a client secret nor any additional API permissions.